**Hi! I finally got the Claude Academy enrollments call working for our Claude Enterprise org, but I only see 20 records and we have way more people than that. Where's the rest?**

They're on later pages. A 200 response from `GET /v1/organizations/academy/enrollments` is a JSON object with two keys: `data`, an array of Academy Enrollment objects (each one a member's progress in a single course), and `next_page`, which is either a string token or null. To fetch the following page, repeat the request with that token as the `page` query parameter.

You saw 20 because that is the default for `limit`, the page size, which accepts values from 1 to 1000. Keep using your Admin API key with the `read:academy` scope. Claude Platform (Claude Console) organizations and those with HIPAA readiness enabled can't call this endpoint.